After a turn stops at its token limit, raising the limit on the follow-up request is generally allowed under Resumable Messages (beta). One combination calls for leaving it alone: prompt caching, Claude Models on Google Cloud (Google managed), and the Python, Go, Java, or PHP SDK. Other clients on that platform order the body so `messages` precedes `resumption` and any top-level field that changes. Those four SDKs instead reuse a single value for the whole turn in `max_tokens`, spelled `MaxTokens` in Go, `.maxTokens()` in Java, and `maxTokens` in PHP.